A karaoke-app team has a script that traces exposed Claude credentials, and it worked for an earlier incident. Run against a leaked Admin API key, it shows none of the organization-management calls that the developer knows the key made last week.

The script queries the Compliance API's Activity Feed with `activity_types[]=compliance_api_accessed`. An Admin API key's calls to the Admin API appear under other activity types, so that filter hides them. The developer should query without it and match on a different actor. In Python, with `activities` as the parsed results:

```python
admin_calls = [
    a for a in activities
    if a["actor"]["type"] == "admin_api_key_actor"
    and a["actor"]["admin_api_key_id"] == leaked_admin_id
]
```

The value of `leaked_admin_id` must be the key's `admin_api_key_id`. That ID has a different prefix from the same key's `api_key_id`, so reusing the old value matches nothing.